Over the holiday break, a school's newsletter agent is on hold. Beatrix, who handles the school's IT, is surprised that its list of future run times is still filled in.

That list is `schedule.cron.upcoming_runs_at` in the Anthropic Terraform provider's `anthropic_beta_deployment` data source (the provider is in public beta), which reads a configured instance of an agent. It holds up to 5 timestamps of upcoming cron occurrences. It is non-empty for both active and paused deployments; for a paused one it reflects what the schedule would do if unpaused. It becomes empty once the deployment is archived, that is, when `archived_at` is set. To confirm the hold, Beatrix reads `status`, which is `active` or `paused`.

```terraform
data "anthropic_beta_deployment" "newsletter" {
  deployment_id = var.deployment_id
}

output "next_runs" {
  value = data.anthropic_beta_deployment.newsletter.schedule.cron.upcoming_runs_at
}
```